**Environment variables set by a FileChanged hook disappear**

*My Claude Code hook reloads variables when `.envrc` changes, and Claude's later Bash commands pick them up fine. But after Claude runs `cd`, they're gone. Aren't they meant to last the whole session?*

They last only until the next directory change. FileChanged hooks, which run when a watched file changes on disk, have access to `CLAUDE_ENV_FILE`. Variables your hook writes to that file carry over into subsequent Bash commands, up to the next CwdChanged event, at which point Claude Code clears them. CwdChanged fires when a shell command in the main conversation changes the working directory, as your `cd` did.

CwdChanged hooks can write to `CLAUDE_ENV_FILE` too, so pairing the two events lets you set variables again for the new directory.